`session.status_idle` and `session.status_terminated` are the status events that a Claude Managed Agents event loop uses to exit. Termination always ends the loop. Idle ends it only when `event.stop_reason.type` is not `"requires_action"`, since that value means the session is waiting on the client and streaming must go on. In TypeScript, a label lets `break loop` leave the loop from within the `switch`.

```typescript
loop: for await (const event of stream) {
  switch (event.type) {
    case "session.status_idle":
      if (event.stop_reason.type !== "requires_action") break loop;
      break;
    case "session.status_terminated":
      break loop;
  }
}
```